A solutions architect must sketch an AI agent system on a whiteboard for a client who keeps asking which part does what.

Anthropic describes the emerging agent architecture as a combination of four layers. The agent loop is the core reasoning system that decides what to do next. The agent runtime is the execution environment, with code and a filesystem. MCP servers are the connections to external tools and data sources. The skills library holds domain expertise and procedural knowledge, packaged as Agent Skills: folders of instructions, scripts and resources loaded on demand.

Anthropic sums up the roles this way: "the loop reasons, the runtime executes, MCP connects, and skills guide." It says this separation makes the system comprehensible and allows each piece to evolve independently, so the architect can draw four boxes with one verb in each.